Batch discounts and prompt caching rates are both part of Claude Platform pricing, alongside the base input and output prices quoted per MTok (million tokens). A developer who knows that Claude Sonnet 5.6 costs $2 / input MTok and $10 / output MTok has the base figures but not those discounts and rates. The complete set is given on the page named Pricing in the Claude Platform docs.